**Am I right that my local Claude Code session can now contact a Remote Control session on another machine first, without waiting for it to write to me?**

Yes. As of Claude Code 2.1.225, `SendMessage` can open a conversation by name with your Remote Control sessions on other machines. Previously it could only reply after such a session had messaged first. `ListAgents` displays those sessions in the form `name [ref]`. The same release added a safeguard for matching names: a Remote Control recipient you have already confirmed is never swapped for a same-named session on the local machine when its own list couldn't be checked.